A data engineer who has lived in PyCharm for years copies functions into another window whenever she wants an AI agent's help, then pastes the results back by hand. Her teammates on the Java side do the same from IntelliJ. Claude Code has a JetBrains extension made for them: it works in IntelliJ, PyCharm, WebStorm, and other JetBrains IDEs. The extension runs the Claude Code CLI in the IDE's terminal and adds a diff viewer and selection sharing, so she can share selected code with Claude and review proposed edits without leaving PyCharm. Third-party providers work with it. Local sessions in the IDE extensions read the same settings, `CLAUDE.md`, and `.mcp.json` files as the CLI and Claude Code Desktop, so the team can mix surfaces on one project.